Writing raw HTTP calls for a stock-footage catalog tool, a developer keeps getting the same 20 storyboard files back and has tried guessing page numbers to see the rest.

Pagination on the Claude Files API list endpoint runs on a cursor, and three names are involved:

- `limit` is a request parameter that caps the files in each response. The default is 20 and the maximum is 1,000.
- `next_page` is the cursor that the response carries.
- `page` is the request parameter that accepts that cursor and fetches the following page.

The loop is therefore: request the list, read `next_page` from the response, and pass that value back as `page`. Files arrive newest first. Neither `page` nor `limit` can be combined with `ids[]`, the parameter for checking a known set of file IDs.